A meteorology student already has a Python list of small drawn images showing a cloud forming. She needs to join them into one animation for Slack, and a few of the images are repeats.

`GIFBuilder`, from the `core.gif_builder` module of the slack-gif-creator skill in Anthropic's anthropics/skills repository, assembles frames and optimizes them for Slack. It has two ways of taking frames. `add_frame(frame)` adds one PIL Image, the image object of the imaging library that the skill uses. `add_frames(frames)` adds a whole list, which suits her case.

The `save()` method writes the file and accepts `num_colors`, `optimize_for_emoji` and `remove_duplicates`:

```python
from core.gif_builder import GIFBuilder

builder = GIFBuilder(width=128, height=128, fps=10)
builder.add_frames(frames)
builder.save('out.gif', num_colors=48, optimize_for_emoji=True, remove_duplicates=True)
```

Fewer colors mean a smaller file. The skill also lists `remove_duplicates=True` among the methods to use only when asked to make the file smaller.